Bookkeeping values that you never send come back when you create an agent in the Claude Managed Agents beta. They identify the resource (`id` and `"type": "agent"`) and date it (`created_at`, `updated_at` and `archived_at`, the last being `null` in the example response for a new coding agent). One more value counts revisions: it begins at 1 and increments with each update that changes the agent. That counter is `version`.